An IT lead at a logistics firm wants Claude kept away from files tagged "Board Only," even when executives who can open those files use Claude in Excel. Sensitivity label blocking does this. On Enterprise plans, Owners and Primary Owners connect their Microsoft Entra tenant and choose Microsoft Purview sensitivity labels in Claude Organization settings. Claude for Excel, PowerPoint, Word, and Outlook are then restricted from reaching files with those labels, even if the user normally has access. The block applies to members signed in with an account in that Claude organization.

She also wonders whether she can now loosen the firm's file permissions. She should keep them. Not all files or surfaces are covered: pasted text, linked content, and calendar items, among others, fall outside it. The setting should not replace the organization's own access controls.